How does the compiler know where the Anthropic library comes from? A freight dispatcher's in-house developer, starting a C# tool that has Claude turn drivers' notes into delivery updates, assumes the code file must declare the dependency itself. He plans to type `#:package Anthropic@*` on its first line.

A standard console project for the Claude API has no need for that directive. `dotnet new console` creates the `.csproj`, and `dotnet add package Anthropic` records the reference to the Anthropic C# SDK, so the dependency is settled before he writes any code. His statements go into `Program.cs`, and `dotnet run` executes them.

```bash
dotnet new console
dotnet add package Anthropic
# edit Program.cs
dotnet run
```

Adding the directive anyway breaks the build. It is .NET file-based-app syntax, and it fails with `CS1024: Preprocessor directive expected` when the file is compiled via an existing `.csproj`.